A build engineer's log shows only "400" or "403" whenever the nightly check of his company's zipped plugin collection fails. He has been guessing at causes from the status number alone.

His job calls Validate Plugin Marketplace Archive (`POST /v1/organizations/plugin_marketplaces/validate_archive`), the Plugins API endpoint that checks a marketplace `.zip` without storing it. When it returns one of its specific errors, the response body names the error: the code is the value of `error.details.error_code`. Logging that field would show `unsupported_charset` or `sandbox_egress_restricted`.

The status alone is ambiguous. A 400 can accompany `unsupported_charset`, but an archive part without a filename or an extra form field is also a 400, and general HTTP errors remain possible. The endpoint is limited to Claude Enterprise organizations; Claude Platform (Claude Console) organizations and those with HIPAA readiness enabled are excluded.